**Which tools would a customer service agent get in the Agent SDK workshop breakouts? I need customer records and tickets.**

Use the `support` tool category, a pre-built group of four tools in the Agent SDK workshop (anthropics/agent-sdk-workshop): `lookup_customer`, `get_ticket`, `list_open_tickets` and `add_ticket_note`. The category reads from `customers.json` and `tickets.json`, and it's useful for both customer support and account management agents.

You enable it by name in the breakout's Python `config.py`:

```python
TOOL_CATEGORIES = ["support"]
```

Each tool's full name has the form `mcp__<category>__<tool>`, so the customer lookup is `mcp__support__lookup_customer` and the note tool is `mcp__support__add_ticket_note`. The tool definitions are in `_shared/tool_library.py`.